**Troubleshooting: Platform Zero Data Retention terms and the Claude Code eligibility prompt**

These entries cover problems a platform can meet on Claude Platform while preparing to check which of its own customers (end customers) are eligible for zero data retention (ZDR), a check that applies to certain models.

**The Verification Portal doesn't show the terms.** Stop and ask your Anthropic account team. On Claude Models on Google Cloud (Google managed), you might have to link a project for **Customer use** first. Ask the account team which project that should be.

**The portal offers to link your organization to another one.** Talk to your account team before going further. A link is something you can't undo yourself.

**Your company accepted ZDR terms earlier, or has only non-promptable offerings.** The Platform Zero Data Retention terms might not be needed in your case. Confirm with the account team before you continue.

**You use Amazon Bedrock and went to the portal address.** Signing in at https://portal.anthropic.com/programs/platform-terms and selecting an organization is the route for organizations on the Claude API. With Amazon Bedrock, start in AWS instead.

**The Claude Code prompt that writes the eligibility code doesn't work.** The prompt is this one:

```text
/claude-api customer-zdr-eligibility
```

It doesn't work in three setups: Claude Code running through a cloud platform, Claude Code running through a Claude apps gateway, and telemetry turned off. Also confirm that you ran `claude update` first and that you are running the prompt in the repository that builds your requests. While you work with it, don't paste end-customer names or the eligibility list into Claude Code.